**Deleting a Claude file with AWS credentials**

With an AWS access key ID, secret access key, session token and region, plus a workspace ID, a developer can delete a file by sending a SigV4-signed curl request. The region appears twice, once in the host name and once in the signing string, while the workspace ID is passed as a header rather than in the URL.

```bash
curl https://aws-external-anthropic.$AWS_REGION.api.aws/v1/files/$FILE_ID -X DELETE -H 'anthropic-version: 2026-10-21' --aws-sigv4 "aws:amz:$AWS_REGION:aws-external-anthropic" --user "$AWS_ACCESS_KEY_ID:$AWS_SECRET_ACCESS_KEY" -H "x-amz-security-token: $AWS_SESSION_TOKEN" -H "anthropic-workspace-id: $ANTHROPIC_AWS_WORKSPACE_ID"
```

That command is the Claude Platform on AWS form of the Delete File endpoint.